**Q: `max_permission` is null on a `cli_plugin_exec_policy_updated` record. So the admin blocked the op?**

No. A block would appear as the value 'blocked'. This Compliance API activity (from `GET /v1/compliance/activities`) records an admin setting or clearing the permission ceiling for an op of a plugin CLI. `max_permission` is the new value, one of 'allow', 'ask' or 'blocked', and it is null when the policy was cleared. Your record shows a clearing.

`previous_max_permission` takes the same three values and holds what the op had before the change. Null there means that no policy existed for the op. For instance, a null previous value with a new value of 'ask' shows a ceiling set on an op that had no policy.